**Setup saved a bad value: start over with a new tunnel?**

*A teammate pasted the wrong ID while setting up our MCP tunnel in Claude Enterprise. I figure the only clean fix is a fresh tunnel. Right?*

A wrong ID has its own fix: you correct the value that setup stored. The same applies when the bad value is a domain. Anthropic describes the procedure on its [Wrong domain or ID](https://platform.claude.com/docs/en/agents-and-tools/mcp-tunnels/claude-enterprise/correct-a-domain-or-id) page for Claude Enterprise MCP tunnels.

Before you create a replacement, keep the tunnel cap in mind. An organization can have 10 tunnels, and every tunnel that isn't archived counts toward that number.